Enterprise Frontier Safeguards calls for a fresh organization in one specific case: the company has a Business Associate Agreement (BAA) with Anthropic and also has Legacy Zero Data Retention (ZDR). Such a company should use EFS, which is in beta, in a new organization. It should not confirm that its current organization is free of protected health information (PHI). That warning covers both channels, the Verification Portal and the account team.